A design engineer hopes that linking her CAD tool will let her quote jobs faster, and she asks what the link involves. Her tool is Onshape, and the Claude for Manufacturing plugin's known-systems reference gives both the steps and a caveat.

The vendor's MCP (Model Context Protocol) server is at `https://fs-mcp.labs.onshape.app/mcp` and is an Onshape Labs app. Adding it means opting in to Onshape Labs, opening the Onshape App Store, finding **FeatureScript MCP Server** and clicking **Subscribe**. Sign-in is automatic, with nothing to generate. Whether the subscription costs anything is not stated publicly, so it is unconfirmed.

No skill in the plugin uses this server, because `design-space-explore` and `rfq-to-quote` are built on Autodesk Fusion. Connecting Onshape therefore enables nothing today, and the reference tells Claude to say so.